**My runner quietly retries until things succeed. Fine?**

*I inherited a script that evaluates our Claude-powered app. Failed requests get retried immediately and never show up in the output. Nice and tidy, right?*

That behavior needs two changes before you climb. Request retries should back off with jitter, meaning randomized waits between attempts, and they should be counted instead of silently absorbed. In the `/claude-api hillclimb` workflow, `runner-scaffold.mjs` asserts this retry behavior by default, along with the check that reads the served `model` from the response rather than from your config. A user-supplied runner such as your inherited script gets neither assertion automatically, so check it for both before round 1.